**Why would the API insist on a token? I'm seeing `resumption_token_required` both in plain requests and on a thread.**

Both can trigger it under the Resumable Messages beta on the Claude API (header `resumption-2026-10-08`). The 400 `invalid_request_error` carries this code when:

- the request has no resumption token and `messages` ends in a server tool call, a server tool result, or an incomplete `thinking` block, or
- on a message thread, a continue request from a paused response has no token and empty `messages`.

Send the token if you have it. Otherwise continue without one: retry an earlier resuming request, start again, or prepare the turn and ask Claude to continue. The code has one further cause, a fallback credit token sent with no resumption token, which has a different fix.